**My Zoom cobrowse customer page works. How does the agent page get its token, and when should it ask?**

It POSTs JSON to the same kind of developer-run token service, with `role: 2` for an agent, plus a `userId` and `userName`. The agent portal example in the Zoom plugin's Cobrowse get-started guide uses `"agent_" + Date.now()` as the ID. It wraps the work in `connectAgent()`, which runs on page load, fetches the JSON Web Token and sets the iframe source. Condensed, without its try/catch:

```javascript
async function connectAgent() {
  const response = await fetch("https://YOUR_TOKEN_SERVICE_BASE_URL", {
    method: "POST",
    headers: { "Content-Type": "application/json" },
    body: JSON.stringify({
      role: 2,
      userId: "agent_" + Date.now(),
      userName: "Support Agent"
    })
  });
  const { token } = await response.json();
  const iframe = document.getElementById("agent-iframe");
  iframe.src = `https://us01-zcb.zoom.us/sdkapi/zcb/frame-templates/desk?access_token=${token}`;
}

connectAgent();
```